Two "audience" fields appear in the setup notes for a wine-pairing recommender on Azure Kubernetes Service (AKS), each with its own value, and a new hire wants to merge them into one config variable.

They should stay apart, because Entra-mediated Workload Identity Federation (WIF) for the Claude API involves two tokens with separate recipients.

The first field is on the federated credential of the managed identity: `--audience api://AzureADTokenExchange`. Microsoft Entra uses this fixed value for incoming Kubernetes service account tokens, and it has no link to Claude.

The second field is `audience` in the Anthropic federation rule, the claim match that allows a token exchange. It must equal the `aud` claim of the Entra-issued token. For v2.0 tokens, that is the client ID of the app registration created to represent the Claude API audience:

```json
"match": { "audience": "<APP_ID>" }
```